Booking a dog-grooming slot means weighing breed, coat and groomer availability. A salon's developer forces Claude Haiku 5.5 to use her booking tool on each request, and notices that the model goes straight to the call without reasoning about any of that.

The `tool_choice` field in the Messages API decides this. Set to `any` or to a named tool, it forces a call, and on Claude Haiku 5.5 a forced call skips thinking: the response starts with the tool call. To let the model think first, she switches to:

```json
{ "tool_choice": { "type": "auto" } }
```

Because nothing forces the call now, the prompt has to say when to use the tool, for example "Call the booking tool once you have chosen a slot." When a response includes `thinking` blocks, her code passes them back unmodified together with the tool results.